**Auditing who can access a Claude Code Security scan project**

Access to a Claude Code Security scan project changes for individual people or for the organization, and the compliance activity feed (`GET /v1/compliance/activities` in the Compliance API) records each kind under its own type. Granting, changing or revoking a person's access is logged as `claude_code_security_scan_project_member_updated`. Sharing the project with the organization, or making it private, is logged as `claude_code_security_scan_project_visibility_updated`. An access audit should filter `activity_types[]` for both values, since each covers a different kind of change.